**Q: My Max plan's API credits should cover my Claude Code sessions once I hit the usage limit, right? They're both Anthropic developer products.**

They won't. Claude Code is excluded from the API credits included with Claude Max, Ultra, and Team plans, and so is extra usage in the Claude apps. Having the credits also leaves your usage limits in Claude and in Claude Code exactly as they were.

Cloud platforms are excluded too: the credits aren't available on any of them, even when you use the Claude Console together with that platform. What the credits do pay for is the Claude API, Claude Managed Agents, the Claude Agent SDK, and the Console playground.